Claude Code requires additional configuration work in non-traditional setups, according to Anthropic's May 14, 2026 article "How Claude Code works in large codebases." The examples Anthropic gives are game engines with large binary assets, environments with unconventional version control, and codebases that non-engineers contribute to. The guidance in that article assumes a conventional setup, meaning engineers as primary contributors, a Git repository and standard directory structures.